**Briefing: HistoPLUS analyses and the Owkin connector's eight tools**

*Subject.* HistoPLUS is the agent that the Owkin connector for Claude currently powers. By Owkin's account in its Claude marketplace listing, HistoPLUS takes H&E slides (tissue sections stained with hematoxylin and eosin) from the TCGA database and turns them into insights that are granular and can be queried.

*Stated research uses.* Owkin names three things that researchers can do with the agent:

1. Quantify distinct cell types.
2. Analyze complex spatial tumor microenvironments, a tumor microenvironment being the cells and tissue that surround a tumor.
3. Validate hypotheses through cohort-level survival analysis, which examines survival across a group of patients rather than for one individual.

*Tools.* The connector provides eight tools, listed in this order:

- `list_cell_types`
- `list_cohorts`
- `features_description`
- `filter_slides`
- `get_histomics`
- `display_slide_thumbnail`
- `survival_analysis`
- `histoplus_help`

*Patterns in the names.* Two tools begin with `list_`, namely `list_cell_types` and `list_cohorts`. Two refer to slides, `filter_slides` and `display_slide_thumbnail`. One, `histoplus_help`, carries the agent's own name. The remaining three are `features_description`, `get_histomics` and `survival_analysis`. Some names echo the wording of the stated research uses: cell types appear in the first use and in `list_cell_types`, while cohorts and survival analysis appear in the third use and in `list_cohorts` and `survival_analysis`.